A junior equity analyst has a long earnings call transcript open and a memo due to the investment committee. She has never used Claude and wants the simplest place to begin.

Claude Chat fits that need. It is the Claude web and desktop app at Claude.ai, a chat interface for conversational drafting, research and analysis, and it runs in the browser, on desktop and on mobile. Anthropic's guide "Claude for the financial industry" says it is often the first place a new user starts, and lists its primary users simply as "Anyone."

The guide's two examples match her day: an analyst can summarize an earnings transcript, or pressure-test a thesis before a memo goes to the committee. Its sample request for this product is "Summarize this report and draft a response."